Suppose a chat app runs on Claude Sonnet 5.5 (`claude-sonnet-5-5`) and wants replies with no thinking ahead of them. Leaving `thinking` out of the Claude Messages API request does not achieve this, since the model then defaults to adaptive thinking. The `disabled` type is no help either, because Claude Sonnet 5.5 rejects it with a 400 error. What removes this up-front thinking is `thinking: {"type": "between_tools"}`, sent with nothing else in the object and with the `effort` level in `output_config` no higher than `high`.